An engineering director has to justify a budget line for an AI agent, and his finance partner asks for one real company's figure on hours given back to developers. He can point to Block, the company behind Square and Cash App. In Anthropic's case study, Block reported that 75% of its engineers saved 8 to 10+ hours every week using codename goose, Block's open source AI agent, which it deployed internally with Claude in Databricks as the default model. The case study ties those hours to faster velocity and less busywork. When he quotes the number, he should keep its limits attached: it is Block's own reported result, it covers three quarters of engineers rather than all of them, and it describes goose running on Claude through the Databricks Data Intelligence Platform.